**Can I find out which system prompt and tools a subagent was running with, straight from its thread object?**

For an ordinary thread, yes. In Claude Managed Agents (beta), `SessionThread.agent` is a resolved snapshot of that agent's config, holding `id`, `name`, `model`, `system`, `tools`, `skills`, `mcp_servers` and `version`. Fetch it with the Python SDK:

```python
client.beta.sessions.threads.retrieve(thread_id, session_id=session_id)
```

Advisor threads, used when the agent consults an advisor mid-turn, are an exception. Their `agent` has just two fields, `{"type": "advisor", "model": ...}`, so there is no `system` or `tools` to read. Threads of agents that a workflow or the coordinator defines are a second exception: they use the `inline` form, which has no `id` or `version`.